**First call from a fresh laptop returns 401. Code is just `AnthropicOkHttpClient.fromEnv()`, and it works on my old machine. What's missing?**

Check first whether the client has a credential, because the Claude API returns a 401 error when it has none. In the Anthropic Java SDK, `fromEnv()` reads system properties such as `anthropic.apiKey` and environment variables such as `ANTHROPIC_API_KEY`. It can also find a credential from a CLI sign-in or from Workload Identity Federation, so your old machine may have authenticated without any key set by hand.

On the new laptop, either set up one of those two sources or pass a credential yourself: a Developer API key through `ANTHROPIC_API_KEY` or `apiKey()`, or an access token through `ANTHROPIC_AUTH_TOKEN` or `authToken()`.